**`drawWebView()` in the Zoom Apps SDK Layers API**

`drawWebView()` places a Zoom app's OSR (Off-Screen Rendering) webview inside the Layers canvas. Its signature, from the partner-built Zoom plugin's Layers API reference in Anthropic's knowledge-work-plugins repository, is:

```typescript
drawWebView(options: DrawWebViewOptions): Promise<GeneralMessageResponse>
```

The options `x` and `y` default to `0`. `width` defaults to the full rendering width and `height` to the full rendering height. All four are `PixelValue` values (`"Npx"`, `"N%"` or a raw number) measured in the OSR target area. `zIndex`, a number controlling stacking order, defaults to `1`.